CONNECTORS.md, a file in the design plugin of Anthropic's knowledge-work-plugins repository, describes plugins as **tool-agnostic**. By this it means that plugins describe their workflows in terms of categories, such as design tool, project tracker and user feedback, rather than in terms of specific products. The file also explains the role of `.mcp.json`: that configuration file pre-configures specific MCP servers, the connectors that attach outside tools to the plugin, but any MCP server in the same category works.